**Briefing: the customer integration example in the Zoom plugin's Cobrowse SDK skill**

Anthropic's knowledge-work-plugins repository on GitHub includes a partner-built Zoom plugin, kept in the directory `partner-built/zoom-plugin`. Its README describes it as "A Claude plugin for planning, building, and debugging Zoom integrations." According to that README, the plugin helps pick the right Zoom surface, shape an implementation, debug failures, and point the user to the relevant Zoom references without requiring a read of the whole documentation tree first.

One of the plugin's skills covers the Cobrowse SDK (an SDK is a software development kit). That skill lives in `skills/cobrowse-sdk`, and among its example files is `examples/customer-integration.md`, titled "Customer Integration". The guidance in that file is a single sentence: "Customer-side integration should initialize the SDK, fetch a server-generated token, then start a session."

Read as a sequence, the sentence sets out three steps:

1. The integration initializes the SDK.
2. It fetches a token, and that token is one generated by a server.
3. It starts a session, which comes last, after initialization and the token fetch.

The example contains no code of its own. For further detail it refers the reader to two other references, one labelled "Get Started" and the other "API (official)". A developer who consults this example therefore gets the order of operations for the customer side from the file itself and follows those two links for the rest.